**MCP endpoints with a path component**

An MCP server's endpoint URL can have a path after the hostname, as in `https://your-server.example.com/mcp`. That path affects which URL to request when verifying a Claude connector's protected resource metadata, the OAuth discovery document that comes from the MCP server. The endpoint's path goes on the end of the standard well-known path `/.well-known/oauth-protected-resource`. For the example endpoint, the result is `/.well-known/oauth-protected-resource/mcp`.